**Q: If I set an auto-update key in a Claude Desktop managed profile, which other settings get locked to the profile?**

Four app-behavior keys bring in the same set: `disableAutoUpdates`, `releaseChannel`, `autoUpdaterEnforcementHours` and `autoUpdaterIdleRestartHours`. When the profile sets any of them, Claude Desktop takes these keys from the profile alone and ignores other sources' values for them:

- `disableAutoUpdates`
- `releaseChannel`
- `updateViaUpdatesHost`
- `egressProxyUrl`
- `egressProxyPacUrl`
- `relaunchEnforcementHours`

A listed key that the profile doesn't set takes its default, so a locally configured proxy is ignored and needs to go in the profile. This per-key behavior applies from Claude Desktop 18.19841.0; earlier versions treated most app-behavior keys as one group.